The hostnames are right, the credential exists, and still a restaurant-booking company's agents get `503` on every single outbound call. This began once the egress gateway was installed for self-hosted Claude Managed Agents on Kubernetes.

The status code narrows the search. The gateway, the `cma-egress` proxy between sandboxes and the internet, uses `403` for a host that isn't on the allowed list. A `503` on all requests points elsewhere, probably to a cluster network that rewrites the pods' addresses. The `--masquerade-all` option of kube-proxy is one setting that does this.

Rewriting matters because a pod's address is how the gateway tells one sandbox from another. The company's engineer should check whether kube-proxy uses `--masquerade-all`, or whether something else in the network alters those addresses, and make sure that each sandbox pod's address reaches the gateway unchanged.